**Q: So I get a ranked list of possible causes from the root-cause-capa skill in Claude for Manufacturing, each with its own tests. That could be a lot of tests. How am I supposed to know which to run first?**

The skill requires one extra line after the ranking for that purpose. It begins "Cheapest discriminating test:" and names the single test, chosen across all the candidate causes, that settles the most for the least effort. It also states which candidates that test separates. Each candidate keeps its own Confirm and Kill tests, while this line appears once for the whole list. In the skill's words, it is "what turns a ranked list into tomorrow morning's plan."